**Q: Where's the complete list of manifest fields for an .mcpb file?**

Look in the `modelcontextprotocol/mcpb` repository on GitHub. An `.mcpb` file is an MCP Bundle, a zip archive that packages a local MCP server with its `manifest.json` for Claude Desktop, and that repository has three references for it:

- The MCPB Manifest Spec gives the full schema with every field: https://github.com/modelcontextprotocol/mcpb/blob/main/MANIFEST.md
- The `examples` directory has example manifests from real-world implementations: https://github.com/modelcontextprotocol/mcpb/tree/main/examples
- The MCPB CLI documentation is the command reference for the tool that generates manifests and packs bundles: https://github.com/modelcontextprotocol/mcpb/blob/main/CLI.md